**Worked example: mapping the Trail Tee in Claude Commerce Agents**

Anthropic's anthropics/commerce-agents repository gives every product or listing record one of three shapes. A *plain* record has no options. A *family* has `options`, and its details list its variants. A *variant* has `option_values` (one value per option), `variant_of` (the family's id), and an id, price and stock of its own.

Suppose a platform holds product P-88, "Trail Tee", in sizes S, M and L. Variant V-1 is size S at 24.00 with 12 in stock, V-2 is M at 24.00 with none, and V-3 is L at 26.00 with 4. The family record is:

```json
{"product_id": "P-88", "title": "Trail Tee", "price": 24.0,
 "options": {"size": ["S", "M", "L"]}}
```

The first entry in `details.variants` is:

```json
{"product_id": "V-1", "price": 24.0, "in_stock": true,
 "option_values": {"size": "S"}, "variant_of": "P-88"}
```

V-1 occupies the ordinary `product_id` field, since no separate variant-id field exists. Both kinds of id share one namespace; had the platform been able to give a parent and a child the same id, the backend would prefix the family id.

Adding the tee to a cart, updating its price or restocking it requires a variant id such as V-1, whereas a pause, promotion or content edit may name P-88. Search matches option values as well as attributes and returns the family, unless the backend has resolved every option from the query, when it may return the variant.

Other catalogs reach these shapes differently. A non-purchasable parent becomes the family and its children the variants. A SKU feed needs a family synthesized from a prefixed group key. Where products are shells that always have variants, a one-variant product is served as plain, under the variant's id.